**Q: Is thinking compatibility between Claude Haiku 4.5 and the newer models two-way?**

One-way. Every Claude model reads thinking blocks, the reasoning sent back from earlier turns, from Claude Opus 4.8, Claude Sonnet 5, Claude Haiku 4.5, and earlier Claude Opus, Sonnet, and Haiku models. Those earlier models read blocks only from each other. So a conversation that moves from Claude Haiku 4.5 to Claude Haiku 5.5 keeps its reasoning, while Claude Haiku 4.5 can't use what Claude Haiku 5.5 thought. An unreadable block never causes an error: the API drops it for that request and doesn't bill it. Keep one full history with all the thinking in it, not a separate history per model.